Lucas fixed one typo in a template file on his recipe service's MCP server, which is a directory connector. Right afterward he asked Claude in a chat to use those instructions, and they wouldn't load, though they had worked that morning.

The cause can be the scan that Anthropic runs on skills served over MCP from directory connectors, and from custom connectors in Enterprise organizations with security scanning turned on. Changing, adding, or removing any file gives the skill a new version. The scan starts when Claude tries to load that version, and it fetches the listed files from the server.

Claude can't load the version until the scan finishes, which can take several minutes. Lucas keeps his server running so the files can be fetched, waits, and tries again. Waiting doesn't guarantee success, because the scan can also block the version.